A marketing analyst pastes a query into her warehouse console, gets back a red error message, and has no idea where to start looking. She asks Claude for help with the Data Analyst plugin from Anthropic's `anthropics/knowledge-work-plugins` repository installed.

The plugin's `sql-queries` skill gives Claude a six-item checklist for a SQL query that fails:

1. Syntax errors: check for dialect-specific syntax.
2. Column not found: verify names against the schema.
3. Type mismatches: cast explicitly.
4. Division by zero: use `NULLIF(denominator, 0)` or dialect-specific safe division.
5. Ambiguous columns: qualify names with a table alias in JOINs.
6. GROUP BY errors: include every non-aggregated column, except that BigQuery allows grouping by alias.

Each item pairs a kind of failure with its check or fix, so the analyst's error message can be matched to a category and handled with the remedy listed for it.